**Filling in plugin options after installation**

Suppose a Claude Code plugin is installed but some of its declared `userConfig` options have no values. If you want a dialog, start a session and enter `/plugin configure my-plugin@my-marketplace`, substituting your own plugin and marketplace names. If you would rather stay in the shell, to see what remains unset or to store values by piping them in on stdin, the command to use is `claude plugin configure`, which requires Claude Code v2.1.285 or later.